A developer who wants Claude to go over an agent's past sessions and reorganize its memory store on the Claude API starts by asking for access at https://claude.com/form/claude-managed-agents, because the capability is in research preview. Requests for it use the beta header `dreaming-2026-04-21` together with `managed-agents-2026-04-01`. The feature behind this form and pair of headers is dreams, part of Claude Managed Agents.